**Questions and answers: MCP tools during a Managed Agents session**

These answers concern Claude Managed Agents (beta) with Model Context Protocol (MCP) servers attached.

**What happens when an MCP tool returns a very large result?**
Output longer than 100,000 characters, roughly 25,000 tokens, is saved automatically to a file in the sandbox. The platform hands the model a truncated preview along with the file's path, and the complete content is available to read at that path.

**Must the session stop after a connection or authentication error?**
No. The developer picks the response: block more interaction, kick off a credential rotation, or proceed without the tools of the server that failed.

**When is a failed MCP connection tried again?**
The retry occurs on the next transition from `session.status_idle` to `session.status_running`.

**Who can disable MCP for a whole organization?**
An organization admin can turn off the MCP connector in the Claude Console. That setting does not exist on Amazon Bedrock.

**Which calls stop working once it is off?**
Three operations fail: starting a session whose agent has MCP servers, adding an MCP server by updating a session, and validating an MCP OAuth credential kept in a vault, which is a registered collection of credentials.